**Narrowest-scope precedence for Claude Tag credentials**

Narrowest-scope precedence decides which credential Claude uses in Claude Tag when two bundles each carry one for the same host. A scope is the level where a bundle applies, and the order is channel over workspace, workspace over **Slack** (all connected workspaces and channels). The order counts only for requests a credential covers. A credential can be limited to certain paths or HTTP methods on a host, and for any other request to that host, Claude uses the next credential that covers it, following the same order.